**The Console refused my delete. Where do I find the reason, and what comes after a successful one?**

*First time retiring an S3 bucket we used with EFS.*

Read the message that the Claude Console shows with the refusal, because it says why. For Enterprise Frontier Safeguards (EFS, in beta) on Claude Platform, the action lives on the Data retention page: find the bucket's row under **Storage destinations** and select **Delete** in that row's menu.

Success means that the row has gone from the list. If it lingers after a few minutes, select **Finish deleting** in the same menu. Only once the row has gone should you remove Anthropic's access, by removing the bucket's IAM roles. You can then delete the Amazon S3 bucket itself.